**Q: What are these AI_FLOW variables in the Claude job, and when do they matter?**

In a Claude Code GitLab CI/CD job (the integration is in beta), the `AI_FLOW_*` variables are `AI_FLOW_INPUT`, `AI_FLOW_CONTEXT` and `AI_FLOW_EVENT`. You use them when the job is invoked through web or API triggers with context payloads. The quick-setup job prints all three:

```yaml
    - echo "$AI_FLOW_INPUT for $AI_FLOW_CONTEXT on $AI_FLOW_EVENT"
```

That job also places `AI_FLOW_INPUT` in Claude's prompt as the task, with a default task as fallback. A typical case is an event listener that spots `@claude` in a comment and calls GitLab's pipeline trigger API with variables like `AI_FLOW_INPUT` and `AI_FLOW_CONTEXT`.